**One of our Claude Enterprise rollout decisions has no natural owner. Nobody here matches the roles Claude Academy suggests. Are we doing it wrong?**

You aren't. Claude Academy's mapping of owners to the five decisions (Structure & Identity, Access, Governance, Spend, Visibility) is a guide to who should be involved, not a rule, and some of these roles have never had to exist before.

When a decision lacks an obvious owner, take the characteristics the role requires to whoever runs the function nearest to it, and ask who should grow into the responsibility. For Visibility, for instance, the characteristic is answering for data risk. Avoid leaving the decision unassigned, since an unowned decision is one of the quickest ways for a rollout to stall.